# Questions administrators ask about Cowork monitoring

**What does Cowork monitoring show?**
It tracks Cowork usage and activity across an organization on a Team or Enterprise plan. Events are exported through OpenTelemetry (OTel) over its logs/events protocol and cover errors, tool usage, API requests, model responses, and user prompts.

**Do events include prompt text if nobody has configured content capture?**
Content is chosen through the organization's **Content capture** checkboxes or the `otlpContentCapture` key deployed to devices. When neither is set, the web, the mobile app, and current versions of Claude Desktop send metadata only. Certain older Claude Desktop versions send content even then.

**Does "metadata only" exclude email addresses and paths?**
It does not. Metadata includes `workspace.host_paths`, and on first-party deployments it includes `user.email`. Both fields are outside the control of the checkboxes and of the `otlpContentCapture` key.

**Our organization uses customer-managed encryption keys. What will the collector miss?**
With customer-managed encryption keys (CMEK), Cowork sessions that run in the cloud send no monitoring events, so the collector receives nothing from them.

**How do we retrieve the transcript of a Cowork session?**
Use the Compliance API, which retrieves Cowork session transcripts on request. Its plan requirement is narrower than that of monitoring, because it needs Enterprise, whereas OTel export is open to both Team and Enterprise.